**Q: My company gets Claude through Google Cloud, the Anthropic managed offering. I read that Anthropic's Terraform provider always needs `organization_id`. True for us?**

**A:** Not for you. That requirement applies on the Claude API. For Claude Models on Google Cloud (Anthropic managed), the Anthropic Terraform provider (`anthropics/anthropic`, in beta) refuses `organization_id`, and it refuses `profile` too. Configure these three arguments instead, here filled from declared variables:

```hcl
provider "anthropic" {
  platform             = "google_cloud"
  google_cloud_project = var.google_cloud_project
  workspace_id         = var.workspace_id
}
```

Authentication uses your Google Cloud credentials rather than Claude API credentials. The set of resources is also smaller on this platform, and Anthropic's Terraform provider docs cover what is available.